Pinning a conversation means sending all of its turns to the model that produced its thinking blocks. Under preserved thinking on the Claude API, this avoids `model_binding_mismatch`, the model-check result for a model that cannot read earlier thinking. The other choice is to continue routing across models and accept the cost: turns handled by the older model run without the reasoning that the newer model produced.